Tier 3 in the integration-management skill of Anthropic's claude-for-legal corporate-legal plugin holds contracts with change of control (CoC) provisions, where the counterparty has a termination or consent right triggered by the close. The skill tells Claude to show this tier separately and prominently, with the line "ACTION REQUIRED: contact counterparty immediately — CoC may already be triggered". The reason is timing: the clause may have triggered on the close date, so a right to terminate may already be running.